Permissions, passwords, collaborators, and email invitations are sharing settings of a padlet, one of the collaborative boards on the Padlet platform. A user can modify each of them in a conversation with Claude, and can also comment on posts and moderate discussion there. The Padlet connector, listed in the Claude marketplace, provides these functions.